A gym-membership assistant built on Claude updates database records and emails members whenever it handles a request. Its developer wants to run eighty test inputs through it without messaging real people.

The claude-api skill's build-eval workflow says to invoke the app in whichever way is closest to production while still safe to run N times in a row. There are three options:

1. Call the app's real entry point directly.
2. Hit the real prod API or endpoint with test or mock user IDs. The code path is real, and the activity is attributed to a test account, so it is isolated and easy to clean up.
3. Call a thin test-mode wrapper around the entry point that mocks only prod-touching dependencies, such as DB writes, outbound emails and external side effects.

He has no test accounts, so he picks the wrapper, mocks the emails and database writes, and leaves everything else real.